Birdwatchers submit free-text sightings to a hobby app, which sorts each into a habitat type. The developer's trick on Claude Sonnet 4 was to end the conversation with an assistant message reading "Habitat:" and let the model complete it. On Claude Sonnet 5.6 the Messages API returns a 400 error:

```text
This model does not support assistant message prefill. The conversation must end with a user message.
```

Prefill is a last assistant turn that the developer has started. Code from Claude Sonnet 4.5, Claude Sonnet 4 or Claude Haiku 4.5 may contain it, and Claude Sonnet 5.6 rejects it.

When a prefill existed to fix the output format, structured outputs replace it, with schema keywords and response handling updated for Claude Sonnet 5.6. Because the app is classifying, it has a second option: a tool with an enum field that lists the habitat types.